After a Model Context Protocol (MCP) interest group session, a contributor named Zofia is troubled that the conversation drifted toward what competing companies charge. She wants to raise it with the project itself and does not know where to send her message.

The MCP Antitrust Policy gives a contact route for matters that it addresses. Zofia sends an email to antitrust@modelcontextprotocol.io and references "Antitrust Policy" in the subject line. The start of her message could look like this:

```
To: antitrust@modelcontextprotocol.io
Subject: Antitrust Policy
```

This address is how she reaches the project on the matter. If she has an antitrust question about the meeting, the policy also requires her, as a participant, to consult her own counsel.